Most evenings Yuki leaves Claude Code working through a game's asset pipeline with several subagents, the helper agents that take on parts of a task. She never reads the short updates on what each one is doing, and she would rather not have requests sent just to write them.

The setting she needs is `CLAUDE_CODE_DISABLE_AGENT_PROGRESS_SUMMARIES`. Set to `1`, it turns off subagent progress summaries and also the requests that write them, so the summaries are not merely hidden.

```bash
CLAUDE_CODE_DISABLE_AGENT_PROGRESS_SUMMARIES=1 claude
```

The release notes for Claude Code 2.1.323 (November 12, 2026) listed the variable and said that it had been available since 2.1.318. If `claude --version` shows 2.1.318 or later, Yuki can use it without updating first.